**Q: We run one app against both the first-party Claude API and Claude Platform on AWS. Should I expect the two to drift apart on models?**

They are kept aligned in three ways. New models typically launch on Claude Platform on AWS on the same day as on the first-party Claude API. "Typically" is the operative word, so same-day arrival is the norm rather than a guarantee.

Deprecation and retirement dates come from one lifecycle schedule: Claude Platform on AWS follows the first-party one, so you track a single set of dates.

Context-window sizes are identical as well. The limit varies from model to model, but a given model has the same context window on both platforms, so your token-limit logic doesn't need a branch for AWS.